Certain agent actions work better with an interface built for them. Asking the user something is an example: the question can appear in a modal with options, and the agent loop can stay blocked until the user replies. Claude Code achieves this by making question-asking a tool. For an agent on the Claude API, this motive for moving an action from bash to a dedicated tool is called rendering.